**Checking when a federation rule changed and which actor did it**

An administrator who wants the time and the actor for a workload identity federation rule's creation, update or archiving can retrieve the rule from the Claude API with Get Federation Rule (`GET /v1/organizations/federation_rules/{federation_rule_id}`), using an `org:admin` OAuth access token rather than an Admin API key. Creation appears in `created_at` and `created_by_actor_id`. Updates are covered by `updated_at` and `updated_by_actor_id`, while archiving uses `archived_at` and `archived_by_actor_id`.